# How to build a Variance review project in Claude

A project in Claude stores files and instructions you reuse, and each chat opened inside it works from them. These steps build one for monthly variance commentary.

1. Go to Projects and click New project.
2. Give it a name. Turn off the Project coordinator switch if you see one, or you won't be able to share the project with your team. Click Create project.
3. Add your commentary template, your account mapping, and last month's approved commentary, which shows Claude your format.
4. Paste in instructions and adjust the details for your team:

```
Use only numbers from the files in this project or from our connected ledger, and give the export row or account for each figure. A variance is material when it is over 10% or $10,000. A positive variance on an expense line is unfavorable. Follow the order in commentary-template.docx.

If something you need isn't available, say so instead of estimating. Do not post anything to the ledger, and do not give tax or audit advice.
```

5. After every close, add that month's budget-vs-actuals export along with its transaction detail.
6. Start all future variance commentary chats inside this project.

To put financial planning and analysis (FP&A) analysts on the same template, mapping, and threshold, share the project with them. Sharing is available on Team and Enterprise plans. Reserve Can edit for the people who own the files, because editors can also change who has access, and give everyone else Can view. Anyone you share with can open every file in the project, so keep out payroll detail and anything else they shouldn't see.